**What's "replay" in message threads, and when am I supposed to do it?**

Replay is how you recover when the Claude API can't continue a thread. Message threads (beta header `message-threads-2026-08-12`) normally let you send only the new messages plus the previous response `id`. If such a continue request returns a 404 whose `error_code` is `thread_not_found`, the server cannot pick the conversation up from there. Send the whole conversation, including your new messages, in a fresh create request with `system` and `tools`:

```json
"thread": {"type": "create"}
```

Later turns then continue from the `id` of that new response. Because replay needs the full history, your client has to keep its own copy of the conversation. The failed 404 request consumed no tokens.